**GitLab and Claude: Why a DevSecOps Company Partnered for Generative AI**

Anthropic's customer story on GitLab calls it the most comprehensive DevSecOps platform, meaning a platform that covers software development, deployment and security together. Companies use it to manage the entire software development lifecycle, and GitLab uses Claude to drive AI-powered features across it.

Adding AI to such a platform involved a tension. Security and speed sit at the core of GitLab's value proposition, so the company needed to weigh the potential of AI against a privacy-first approach to embedding AI capabilities across the platform. The breadth of the company's stated purpose formed part of that context. Taylor McCaslin, Group Manager of Product, Data Science AI/ML at GitLab, put it this way: "Our mission is to enable everyone to contribute to and co-create the software that powers our world." McCaslin added, "That's a major undertaking we do not take lightly."

When GitLab set out to integrate generative AI, it recognized that collaborating with an AI company like Anthropic would be the most effective way to bring the technology into its platform. Principal Engineer Jessie Young tied the reasoning to GitLab's own specialty: "As a company that specializes in APIs, we wanted to weave AI into various features without reinventing the wheel." According to Young, the partnership with Anthropic gave GitLab access to AI models that were powerful, easy to use and able to integrate seamlessly with the platform.